**Q: The conformance run is all green for the example Postgres session store in the Claude Agent SDK, so I assume it supports session summaries?**

It doesn't. In the TypeScript SDK's conformance suite for `SessionStore` adapters (the classes that keep session transcripts in an external backend), a check for an optional method passes without testing anything when the adapter doesn't implement that method. A green result for such a check means only that there was nothing to exercise.

`listSessionSummaries` is one of those optional methods, and none of the three reference adapters, S3, Redis or Postgres, implements it. The same caution applies to an adapter you write: a full pass doesn't show which optional methods exist, so check the class itself.